Every week, a business development lead worries that he has missed a regulatory decision or a trial result from one of the companies he hopes to partner with. General news feeds bury those items among unrelated stories and rarely show where a claim came from.

Proactive monitoring of opportunities is one of the functions that the Maven Bio listing in the Claude marketplace names for its connector. It covers three kinds of signal: FDA actions, trial readouts and press releases. Two properties described in the listing address his complaints. The signals are scoped to the entities that a monitor tracks, so they concern what that monitor follows. Each signal also carries its source, which lets him check the origin of an item before he forwards it to his team.